**Can the async loop tutorial take more than its one opening prompt, or is the design single-shot?**

As written, it sends one user message at the start, but two changes let it accept more. Anthropic's "Build an async tool loop" tutorial for the Claude Messages API has a helper that adds tool results to the history. That helper expects the last message to contain only results, and it rebuilds the message. So store the user's text apart from the results, let the helper build each `user` message, and place the text after the results.

The other change concerns waiting. Stop waiting as soon as the user sends a message, both while the loop holds a `wait` call unanswered and while it waits after Claude ends its turn.